Keepalives can keep arriving forever from a streaming connection that has hung, so a timer that waits for silence may never fire. In an eval of a Claude app, such a case would hold its concurrency slot indefinitely. Only a cap on the case's total elapsed time reliably frees it. That cap is the hard per-case wall-clock ceiling, and a case that hits it is logged as a timeout instead of receiving a score of zero.